A buyer suspects that a vendor's material is behind a string of rejects and hopes the investigation will say so, but the defect report never recorded which lot the parts came from. The claude-for-manufacturing plugin in the GitHub repository anthropics/claude-plugins-official addresses this gap in its contract for the NCR, the nonconformance report emitted by `ncr-writeup` and consumed by `root-cause-capa`. When `lot_number` is absent, `root-cause-capa` degrades instead of blocking. Lot-clustering analysis cannot run, so a supplier-caused determination cannot be reached on lot evidence. The buyer will not get a finding against the vendor by that route from this record. The field, which also drives traceability scope, appears with its verbatim form in the contract's made-up sample:

```yaml
lot_number: LOT-77219
lot_number_verbatim: "77219"
```